Server-side fallback, the beta Claude API feature that retries a refused request on another model, supports ten models:

- `claude-fable-5-2`, `claude-fable-5-1` and `claude-fable-5`
- `claude-mythos-5-2` and `claude-mythos-5-1`
- `claude-opus-5-6`, `claude-opus-5-5` and `claude-opus-5`
- `claude-sonnet-5-6` and `claude-sonnet-5-5`

The feature uses the beta header `server-side-fallback-2026-07-01`.